A test in an HR-software company's reporting service asserts that no page of cost results exceeds the requested 20 rows. It began failing the day a teammate added a breakdown by kind of charge.

The assertion is wrong for this query. The cost endpoint of the Usage and Cost Analytics API (beta), `GET /v1/organizations/analytics/cost`, has two dimensions that the usage endpoint lacks. `group_by[]=cost_type` splits each row into one row for every cost type, and `group_by[]=token_type` splits token cost into one row for every token type. `limit` doesn't apply to either, so a page can hold more than `limit` rows.

The same two dimensions are exempt from the five-dimension cap on `group_by[]`. A request may list five ordinary dimensions, such as `model` and `actor`, and still add both `cost_type` and `token_type`. Grouping by either one makes `requests` `null` on every row.